An operations manager for a video-captioning service keeps a browser tab open on the Claude Console and plans to cut off any linked client whose token count passes a number he picked.

This workaround doesn't fit how the User profiles page works under linked billing in the Claude Platform OAuth beta. Its usage figures refresh roughly once an hour, and a given request can take a few hours to show up. A client could run well past his number before the page reflected it.

These figures shouldn't be used to stop a customer's usage at an amount the app owner chooses. That job belongs to the customer's own spend caps. He can point clients to their spend caps and treat the Console numbers as a delayed view for reviewing activity.